**Isn't MRR the average rank of all the relevant chunks I retrieved?**

No, only the first correct result matters. Mean Reciprocal Rank (MRR) measures how near the top of the results a relevant item appears. The Claude Cookbook guide "Retrieval augmented generation" computes the value for a single query with this Python function:

```python
def calculate_mrr(retrieved_links: list[str], correct_links: set[str]) -> float:
    for i, link in enumerate(retrieved_links, 1):
        if link in correct_links:
            return 1 / i
    return 0
```

Positions are counted from 1, and the loop returns `1 / i` as soon as it meets a link that is in `correct_links`. A correct link in first place scores 1, and a first hit in second place scores 0.5, whatever follows it. When none of the retrieved links is correct, the function returns 0.